Tomasz is a student cleaning up an old laptop project, and he asked Claude to delete leftover folders. Most commands went through on their own, but a removal command paused and asked him first. He had expected everything to run silently.

He is using Claude Code with Bash sandboxing, the feature where the operating system limits where Claude's shell commands can write files and which hosts they can reach, together with auto-allow. Auto-allow approves most sandboxed Bash commands with no prompt, and deletion has a specific exception. When a top-level `rm` or `rmdir` command targets a path that Claude Code recognizes as a critical path, Claude Code can still ask about it or block it, regardless of auto-allow. The prompt Tomasz saw is that exception at work, so he should check which path the command names before answering.